`UPDATE deployments SET paused = TRUE` is the start of the statement that pauses scheduled deployments in a restored self-hosted Claude Managed Agents database. It changes every deployment that is neither archived nor already paused. On Kubernetes, connect to `<database>` as `<role>`, the two names in your server's connection string, and run:

```sql
UPDATE deployments SET paused = TRUE, next_run_at = NULL
  WHERE archived_at IS NULL AND NOT paused RETURNING id;
```

Save the output, since it lists the IDs that you paused. The statement is needed only when the backup was taken on 0.20.0 or later.